**What exactly is an "Analytics API key"?**

*The term keeps coming up for Claude Enterprise. Is it its own kind of credential, and what can it reach?*

It is an Enterprise Admin API key, created in claude.ai, that carries the `read:analytics` scope.

With `read:analytics`, the key works with two APIs. One is the Claude Enterprise Analytics API, which reports engagement, adoption and cost across Claude products. The other is the Usage and Cost Analytics API, which reports token usage and cost.

That scope does not extend to Admin API endpoints such as the ones for members and invites. To call those, an Enterprise Admin API key needs other scopes, so a script that lists invites can't rely on `read:analytics` alone.